**What goes into a Zoom SDK app's JWT**

Producing a JSON Web Token (JWT) for a Zoom SDK app takes one credential for the payload and another for the signature. Signing is done with the SDK Secret, which the developer has to keep secret, and the value placed in the payload is the SDK Key. The Zoom App Marketplace reference of the partner-built Zoom plugin for Claude, in Anthropic's `knowledge-work-plugins` repository, assigns these roles.